Users of a market-intelligence product are tired of approving parallel research one question at a time. After they select an in-depth session, they expect the agent to proceed on its own, and the developer needs somewhere to record that permission.

In an orchestration mode on the Claude API, that permission is called standing consent, and it is written into the orchestration tool's description. The description says that as long as the mode is on, the model should author and run a workflow for every substantive task without checking first. Anthropic's example names the tool Workflow, and its description includes this sentence: "Author and run a workflow for every substantive task by default, and lean toward verifying findings adversarially."

The consent is conditional. A mid-conversation system message, on models and platforms that support it, signals whether the mode is on. Once a message says the mode is off, the tool's normal opt-in rule returns.